**`cacheScope`: values and default**

`cacheScope` is the field in the Model Context Protocol (MCP) proposal SEP-2549 (created 2026-04-09, Final) that controls who may cache a response. It is analogous to HTTP `Cache-Control: public` versus `Cache-Control: private`.

```typescript
cacheScope: "public" | "private";
```

If the field is absent, it defaults to `"public"`, which allows shared caches such as gateways and proxies to serve the response to any user. The current MCP specification, not this historical proposal, is authoritative on the requirement.